The Canopy build plan is the file `prompts/canopy/BUILD_PLAN.md` in the GitHub repository anthropics/riv2025-long-horizon-coding-agent-demo, which was built for the AWS re:Invent 2025 demo and is now archived. It is a project specification for Canopy, a JIRA-like project management application. Among the files it specifies is `shared/src/types.ts`, where every TypeScript type comes from a Zod schema and none is written by hand. The file opens with this comment:

```typescript
// shared/src/types.ts — ALL types derived from Zod schemas, NEVER manually defined
```